An archived memory store in Claude Managed Agents cannot be referenced by new sessions, and the same rule covers archived agents and archived environments. Sessions that already exist are not stopped by the archive and keep going. For the memory store there is a further consequence: writes from those existing sessions do not reach it. Since archiving is permanent and has no unarchive, these effects cannot be undone afterwards.